Fallback credit is what a developer uses when writing a Claude refusal retry by hand. The hand-written route is the right one in two cases: the application calls the Claude API directly over HTTP, or it needs custom retry logic. In those cases the developer skips client-side fallback, the beta SDK middleware that otherwise performs the retry and redeems the credit so that a cached conversation isn't billed as a second cache write.